`POST /v1/organizations/telemetry_destinations/{destination_id}/test` is the test call in the Claude API's beta Telemetry Destinations endpoints. It sends one test span, named `anthropic.test`, to the registered OpenTelemetry destination, using the headers registered for that destination. The span is sent once, without retries, and the call reports the destination's answer.

```
POST /v1/organizations/telemetry_destinations/{destination_id}/test
```